3,110,400 bytes is the size of one 1920×1080 raw video frame from the Zoom Windows Meeting SDK, the product of 1920 * 1080 * 1.5. Within that buffer the planes run in the order Y, U, V. The two later planes are 960 * 540 bytes each, and the opening Y plane is the full 1920 * 1080 bytes. These figures come from the worked YUV420 layout that the Zoom plugin's troubleshooting guide provides for diagnosing video data format issues.